After a developer pasted a password into a Claude chat, a security analyst named Joel was asked two things: how often does this happen, and who uses Claude where? He could answer neither.

Check Point's Workforce AI Security integration with the Claude Compliance API answers both. It gives enterprises audit-grade visibility into Claude usage across surfaces and organization-level MCP servers, with per-user and per-surface usage analytics. It also performs content-level exposure analysis across chats and uploaded files, flagging PII (personally identifiable information), credentials and regulated data for existing security workflows.

Chats and uploaded files are part of the Claude Enterprise data in the Compliance API; conversation content is not available for Claude Platform. Joel's Primary Owner enables the API in Organization settings > API, a key is created, and he follows the Check Point setup guide.